**Need an ETA for a 120-case eval of our Claude app. Formula?**

Run a small pilot of M cases, time it end-to-end, and scale it up to the N cases in the full set:

```
full-run time = (pilot wall-clock) × (N cases / M pilot cases)
```

For example, a pilot of 8 cases that took 6 minutes from start to finish projects to 6 × (120 / 8) = 90 minutes. Wall-clock means elapsed time for the entire pilot, so start the timer when the run begins and stop it when the run is done. Never substitute a gut feeling for that measurement. The minutes you announce before launching the run should be this scaled number.